`tool_policies` is an array on each connector in the Claude Connectors API (beta, Claude Enterprise only) that states the most the owner lets members allow per tool. Each entry pairs a `tool_name`, or `*` for the connector-wide default, with a `max_permission`: `allow` (Claude calls the tool without asking), `ask` (the member approves each call) or `blocked` (the tool cannot be used). Tools without an entry are unrestricted. The `*` entry comes first, then entries by `tool_name`, each name once.

```json
"tool_policies": [
  { "max_permission": "ask", "tool_name": "*" }
]
```